# Recipe: labeled logo drafts with the Files API in Python

A design tool asks Claude Opus 5.6 about the same logo drafts again and again. Uploading each draft once with the Files API, then citing its `file_id`, keeps request bodies small however many images pile up. Amazon Bedrock and Claude Models on Google Cloud (Google managed) support base64 sources only, so the recipe does not work there.

```python
client = anthropic.Anthropic()

with open("draft-a.jpg", "rb") as f:
    first = client.files.upload(file=("draft-a.jpg", f, "image/jpeg"))
with open("draft-b.png", "rb") as f:
    second = client.files.upload(file=("draft-b.png", f, "image/png"))

message = client.messages.create(
    model="claude-opus-5-6",
    max_tokens=1024,
    messages=[{
        "role": "user",
        "content": [
            {"type": "text", "text": "Image 1:"},
            {"type": "image", "source": {"type": "file", "file_id": first.id}},
            {"type": "text", "text": "Image 2:"},
            {"type": "image", "source": {"type": "file", "file_id": second.id}},
            {"type": "text", "text": "Which image has the more legible lettering?"},
        ],
    }],
)
print(message.content)
```

**Labels.** The content alternates a label and an image, then ends with the question. `Image 1:` and `Image 2:` become names usable in this prompt and in follow-up turns.

**Formats.** Export drafts as JPEG, PNG, GIF or WebP (`image/jpeg`, `image/png`, `image/gif`, `image/webp`). An animated logo contributes its first frame only, because animation is unsupported.

**Scaling up.** An API request holds up to 100 images on models with a 200k-token context window and up to 600 on the rest, while claude.ai takes 20 per message. Request size limits can be hit sooner; the first-party Claude API allows 128 MB, and other platforms have their own figures. File references do not remove every risk: many large images can still fail short of 600, so downsample or otherwise shrink files before uploading.